A parish archivist has decades of newsletters combined into one enormous document and wants Claude to help trace a family name through them. The combined file runs into the upload limits.

For larger files, the suggested approach in Claude is to divide them into smaller sections so that each stays within the limits. He could split the newsletters by decade and upload the pieces separately.

The targets depend on where he uploads. A chat allows 500MB per file and up to 20 files, a project allows 30MB per file with total content that fits Claude's context window, and PDFs can't exceed 1000 pages. Additional token limits may apply based on how long the extracted content is.